**Two similar errors about a different organization**

An IT help desk technician has two tickets that both say "Slack says Claude is connected to another organization," and he's about to send one reply to both. In Claude Tag, the Claude app in Slack, these may be separate errors.

"This workspace is connected to a different Claude organization" concerns a person who selected **Connect Claude account** with an account from the wrong organization. That person signs in with an account from the paired organization.

"Already connected to a different organization" appears when the console rejects a workspace pairing code during setup, because the workspace is paired elsewhere. An Owner in the organization holding the pairing disconnects the workspace, and then `@Claude connect` is sent again for a fresh code. Disconnecting irreversibly deletes the workspace's Claude data, including memory, channel configurations, sessions and routines.